**Express has already parsed the JSON for me, so the normal way to check a Zoom webhook signature is to run `JSON.stringify(req.body)` and hash that. Correct?**

No, that is only the fallback. Zoom webhook signature verification should use the raw request body and avoid re-serializing the JSON. The Express.js example in the Zoom plugin's `setup-zoom-webhooks` skill (anthropics/knowledge-work-plugins) saves the raw bytes through the JSON parser's `verify` hook:

```javascript
app.use(require('express').json({
  verify: (req, _res, buf) => { req.rawBody = buf; }
}));
```

Inside the handler it then chooses the body to sign:

```javascript
const body = req.rawBody ? req.rawBody.toString('utf8') : JSON.stringify(req.body);
```

So `req.rawBody.toString('utf8')` is what normally goes into the signed string, and `JSON.stringify(req.body)` is used only when no raw body exists.